**`agent.message`, `agent.tool_use` and `session.status_idle`**

These are three key event types from a managed agent session on Claude Platform. `agent.message` carries Claude's text in `event.content` blocks of type `text`. `agent.tool_use` names the tool Claude picked in `event.name`. `session.status_idle` means the agent has stopped and is waiting for input, not necessarily finished. In Python, loop inside the stream's `with` block and branch on `event.type`:

```python
with client.beta.sessions.events.stream(session_id=session.id) as stream:
    # send the kickoff message here, then:
    for event in stream:
        if event.type == "agent.message":
            for block in event.content:
                if block.type == "text":
                    print(block.text, end="", flush=True)
        elif event.type == "agent.tool_use":
            print(f"\n[tool] {event.name}")
        elif event.type == "session.status_idle":
            break
```